**Q: Do I need special rule names to block tools that Code Mode calls from its JavaScript?**

No. In Claude Code's experimental Code Mode, Claude writes JavaScript that makes the tool calls, and you control those calls under each tool's usual name, such as `Bash` or an MCP tool's name. Write `deny` and `ask` permission rules and `PreToolUse` hooks (hooks that check a call before it runs) against those names.

One warning applies to shell commands. Bash rules match the text of a command, so Claude can run a denied command in a form that the rule doesn't match. That gap exists with or without Code Mode. When you need limits that don't depend on command text, use Claude Code's sandboxing.